**I thought passing `organization_id` would let any Compliance Access Key read any sibling organization's plugins. Mine was restricted to a single org when it was made.**

A restricted key doesn't reach siblings. On the read endpoints of the Plugins API (part of the Admin API), a Compliance Access Key that is restricted to one organization reads that organization and nothing else. Choosing a different linked organization with the `organization_id` query parameter is something a key covering the parent organization can do. There is also a third kind of key to know about: one with no organization of its own. That key must send `organization_id` on every Plugins API read. In each case the key needs `read:compliance_org_data` and the Compliance API must be on.